On a small team building an internal dashboard, a front-end developer wants a panel that receives one thread's activity as a stream instead of as a fetched list. His backend already knows which session and which thread the panel should follow.

For this, the beta sessions reference of the Claude API documents Stream Session Thread Events. The endpoint streams the events of a session thread, identified by its session ID and its thread ID, and it uses the GET method:

```
GET /v1/sessions/{session_id}/threads/{thread_id}/stream
```

The developer fills `{session_id}` and `{thread_id}` with the values his backend holds. The path ends in `stream`, which separates it from List Session Thread Events, the sibling endpoint whose path has the same prefix and ends in `events`.